Approving a payment and approving the deletion of data are the kinds of sign-off that Anthropic's Claude changelog says a user can give in the middle of a server call. A Model Context Protocol (MCP) server makes this possible by pausing to display a form or send a link, and then carrying on where it left off. The mechanism, usable with servers that support it, is known as MCP elicitation.